A developer of a recipe-planning app lets a quick model draft weekly menus with mid-task guidance from a smarter model. Some menus turn out odd, and she wants to review those runs a week later. She assumes the guidance sits on Anthropic's servers for later lookup.

Her app uses the advisor tool, a beta feature in which an executor model consults an advisor model during generation. Anthropic runs the advisor server-side, but the advisor model's output comes back in the API response, and nothing is stored server-side once that response is delivered. On the Messages API, the executor emits a `server_tool_use` block, and the advisor's answer arrives in an `advisor_tool_result` block.

For later review, her application has to keep its own copy. She should save each response, including its `advisor_tool_result` blocks, at the moment it arrives, since the tool leaves no server-side copy behind afterward.